**`PeekMessage` in the Zoom plugin's Windows message loop guide**

`PeekMessage` is the non-blocking way to read Windows messages, as described in the Windows message loop guide of the Zoom plugin (anthropics/knowledge-work-plugins). If the queue holds no messages, the call returns immediately. The guide rates its flexibility as high, with one warning: a loop built on it can spin the CPU, so a sleep should be added. Processing these messages is how Zoom Windows SDK callbacks get delivered.

```cpp
MSG msg;
while (PeekMessage(&msg, NULL, 0, 0, PM_REMOVE)) {
    TranslateMessage(&msg);
    DispatchMessage(&msg);
}
std::this_thread::sleep_for(std::chrono::milliseconds(100));
```